**Finding External Storage with no user profile**

An organization's External Storage may be bound to a user profile (an ID like `uprof_...`) or to none. Unbound storage has no profile ID to filter on, so the Claude API's beta List External Storage endpoint, `GET /v1/organizations/external_storage`, selects it with a blank value in the profile filter. Concretely, the caller includes an empty entry in the `user_profile_ids[]` query parameter, an array that accepts up to 10 entries with repeats counted.